A comic-book pricing guide keeps an allowlist in its config file of models that may receive a JSON schema with the request. The list stops at the Claude 4 series, and the maintainer wants to extend it without guessing.

The feature in question is structured outputs, which make replies on the Claude API follow a schema. Beyond the 4-series models, fourteen IDs support it:

- Fable: claude-fable-5-2, claude-fable-5-1, claude-fable-5
- Mythos: claude-mythos-5-2, claude-mythos-5-1, claude-mythos-5, claude-mythos-preview
- Opus: claude-opus-5-6, claude-opus-5-5, claude-opus-5
- Sonnet: claude-sonnet-5-6, claude-sonnet-5-5, claude-sonnet-5
- Haiku: claude-haiku-5-5

Any of them can join the allowlist. Support doesn't make them interchangeable for every schema, because some rules and limits differ on Claude 5.5 and earlier models. The pricing schema is worth testing on each model the guide plans to use.